**Platform team has one prebuilt plugin directory, my team has another. Can a container use both, and which wins on overlap?**

Both can be used. Those prebuilt directories are what Claude Code calls seeds, and the `CLAUDE_CODE_PLUGIN_SEED_DIR` variable in the container's environment tells Claude Code where they are. A single seed looks like `CLAUDE_CODE_PLUGIN_SEED_DIR=/opt/claude-seed`. For several, join the paths with `:` on Unix or `;` on Windows:

```bash
CLAUDE_CODE_PLUGIN_SEED_DIR=/opt/team-seed:/opt/claude-seed
```

Order settles any overlap. For a given marketplace or plugin cache, Claude Code takes the first seed that contains it, so in this example `/opt/team-seed` supplies anything present in both. Pointing at a seed doesn't enable its plugins; each still needs an `enabledPlugins` entry in managed settings or the repository's `.claude/settings.json`.